Overnight, a library consortium's agent merges duplicate catalogue records using shell commands. Its developer has two separate worries: the agent as a whole might keep working and spending, and an individual command might do more than intended.

Claude Managed Agents (beta) has a set of limits for each worry. The agent loop, which runs on Anthropic's servers and drives the work, is bounded by the tool set, the permission policies, and the budget that the developer sets. A budget's amount is given in cents, so "500" means $5. The `bash` tool and the file tools run in the sandbox and are bounded by environment networking, the tool set, and permission policies. Two controls appear on both lists. The budget is listed for the loop, and environment networking is listed for the sandbox tools. None of these limits stands in for another.